**A precondition for translated captions in the Windows Zoom Meeting SDK**

Translation depends on the meeting's settings as well as on an app's code. Choosing a target language with `SetTranslationLanguage()` on `IClosedCaptionController` is one part of the setup, but the Zoom plugin's captions guide in anthropics/knowledge-work-plugins warns that translation works only when a particular option has been enabled in the meeting settings. The option in question is multi-language transcription.